A Java service that holds a bearer token for Amazon Bedrock, and no AWS credentials, can give that token to the Anthropic Java SDK from the environment or programmatically. For the first route, export `AWS_BEARER_TOKEN_BEDROCK` and pass `BedrockBackend.fromEnv()` to `.backend(...)`. For the second, build the backend yourself as shown below. Both routes to Claude use the `BedrockBackend` class.

```java
import com.anthropic.bedrock.backends.BedrockBackend;
import com.anthropic.client.AnthropicClient;
import com.anthropic.client.okhttp.AnthropicOkHttpClient;
import software.amazon.awssdk.regions.Region;

void main() {
    AnthropicClient client = AnthropicOkHttpClient.builder()
        .backend(BedrockBackend.builder()
            .apiKey("your-bearer-token")
            .region(Region.US_WEST_2)
            .build())
        .build();
}
```